One setting change on Claude Platform or Claude Models on Google Cloud (Anthropic managed) leaves a workspace with Access Transparency for good, meaning a record of Anthropic personnel access to covered data that you can't disable. The person able to make the change is an Organization Admin, and accepting the Enterprise Frontier Safeguards (EFS) beta terms is what enables it. The change in question is turning off Anthropic Human Review for that workspace.